Anyone curious about the instructions that Claude Fable 5.2 runs under on claude.ai or in the Claude apps can read them directly, because Anthropic makes that text available. It is the model's system prompt for those products. The place to look is the Claude Platform release notes, where the system prompts part has an entry for Claude Fable 5.2.